HIPAA-ready access to the Claude API has two setup paths. Eligible organizations enable it directly in the Claude Console under Anthropic's standard Business Associate Agreement (BAA). Organizations that require a negotiated BAA work with their account team. The self-serve Console configuration isn't available to an organization with a zero data retention (ZDR) arrangement, and the HIPAA Implementation Guide explains how the BAA applies to such an organization. Once enabled, HIPAA readiness is permanent.